A bootcamp graduate in his first job has been told that the reports page "takes forever." He doesn't know what kinds of mistakes to look for.

A checklist of common causes is given in Anthropic's article "Optimize code performance quickly" (October 6, 2025):

- algorithmic bottlenecks, such as O(n²) complexity from nested loops, where work grows with the square of the input size
- N+1 database query problems, in which database calls are made inside loops
- inefficient database queries that don't use indexes properly
- lack of caching for repeated operations
- redundant data processing

He can read the reports code against each item in turn. More than one cause may be present: in the article's sample exchange, Claude finds both a nested loop and a database call inside the inner loop of a 20-line function.